**MCP Tunnels, the session delta accumulator and `agent-memory-2026-07-22` (PHP)**

MCP Tunnels became supported in the Anthropic PHP SDK with version 0.37.0, released on 2026-07-16. That version also added a helper, the session delta accumulator, for `agent.message` previews. The release just before it, version 0.36.0 (2026-07-02), had added the beta header `agent-memory-2026-07-22`.